**Draining `receive_response()` between queries**

`ClaudeSDKClient.receive_response()` in the Python Claude Agent SDK returns an `AsyncIterator[Message]` that ends after a `ResultMessage`. The Claude Cookbook vulnerability detection agent (April 22, 2026) reads that iterator to its end before calling `query()` again on the same client, which leaves a clean stream for the next turn.

```python
await tm_agent.query(BOOTSTRAP_PROMPT)
draft_tm = await collect(tm_agent.receive_response())
await tm_agent.query(INTERVIEW_PROMPT)
```

`tm_agent` is the open client, and `collect()` is the recipe's helper whose `async for` loop consumes every message through the terminating one.